How large is an uploaded file, when was it created, and when does it expire? The answers are in `size_bytes`, `created_at` and `expires_at`, the last of which may be `null`. Alongside them come `filename`, `mime_type`, `downloadable`, a `type` of `"file"`, and an `id` such as `"file_011CNha8iCJcU1wXNR6q4V8w"`. Together these fields make up the file object that the Claude Files API returns from an upload.